**Q: We've got a summary-indexed RAG prototype running on Claude. What should we tune next?**

The Claude Cookbook's summarization guide lists three best practices for summarization RAG, meaning retrieval in which document summaries are ranked against a query before a model answers.

First, experiment with summary length. Try different lengths until you find the right balance between conciseness and informativeness. Second, consider iterative reranking: several rounds of reranking can give more precise results, especially with larger document sets. Third, add caching mechanisms for both the summaries and the initial rankings, which improves performance on repeated queries. If your team keeps asking the same questions about the same set of leases, for instance, stored summaries and rankings spare you from computing them again.